**Keeping the key out of the code**

Noor writes a small Java tool that sends recipe descriptions to Claude for a cooking website. She runs it on her laptop and on a shared server, each with a different API key, and she is tired of editing a string in the source before every run.

The Anthropic SDK for Java, which provides access to the Claude API from Java applications, can take its configuration from the environment. One statement creates the client, the object through which requests are sent:

```java
import com.anthropic.client.AnthropicClient;
import com.anthropic.client.okhttp.AnthropicOkHttpClient;

AnthropicClient client = AnthropicOkHttpClient.fromEnv();
```

The `fromEnv()` method configures the client using the `ANTHROPIC_API_KEY` environment variable. Noor sets that variable to one key on her laptop and to the other key on the server, and the Java code stays identical on both machines.